An asset manager about to launch a fund asks whether an administrator's use of AI would change anything he would notice. Anthropic's case study of Alter Domus, whose AI platform is built on Claude, makes three relevant claims. Because document volume no longer translates directly into manual review, Alter Domus can take on new mandates and put the capacity it gains into parts of the service that need a person. Where document review sits on the path to onboarding, faster processing also helps new funds go live sooner. And answers from DomusAI, the company's internal AI assistant, are more consistent across teams and jurisdictions because everyone draws on the same knowledge.